Sheet music, practice prompts and a metronome control all come from one local Model Context Protocol (MCP) server in a piano practice app written in TypeScript. The developer has been copying fields between objects by hand so Claude can use them, and the code keeps growing.

The Anthropic TypeScript SDK has client-side MCP helpers that convert MCP types to Claude API types. Install it with the MCP SDK, which provides the client connection:

```bash
npm install @anthropic-ai/sdk @modelcontextprotocol/sdk
```

Four helpers replace the copying:

- `mcpTools(tools, mcpClient)` turns the metronome tools into Claude API tools for `client.beta.messages.toolRunner()`.
- `mcpMessages(messages)` turns a practice prompt's messages into Claude API message format.
- `mcpResourceToContent(resource)` turns a resource into a content block for a message.
- `mcpResourceToFile(resource)` turns a resource into a file object to upload.

The first two take whole lists, while the resource helpers take one resource each.